The `low` and `medium` effort levels serve different needs on Claude Opus 4.8. Effort is the parameter that trades Claude's intelligence against token spend. Reserve `low` for short, scoped tasks and for latency-sensitive workloads that are not intelligence-sensitive. Choose `medium` for cost-sensitive use cases that need to cut token usage and can accept some loss of intelligence.